**Q: If S&P's tools come back without a figure, the tear-sheet skill lets Claude fill in a reasonable estimate from what it already knows, doesn't it?**

It forbids that. The tear-sheet skill in the S&P Global plugin (anthropics/financial-services) says: "Never fabricate data. If the tools don't return a number, do not estimate from training knowledge."

The prescribed response to incomplete results is to try alternative tools or narrower queries first. When the company summary lacks segment detail, for example, Claude should try the segments tool directly. Should a targeted retry still fail to return the data point, Claude moves on and labels it "N/A" or "Not disclosed" in the tear sheet.